An engineer inherits a sluggish trivia-night question generator, and her instinct is to fire a few hundred test requests at the Claude API with a stopwatch running.

That test is the one paid option among three ways to find where the time goes, so it belongs last. First come the application's own timing logs, which cost nothing to read: per-call timestamps and `usage` objects, rolled up per task. Second is the code, also unbilled, where the request-building logic and the agent loop show structural facts that no log records. Third is the timed baseline run, which measures the current setup with live requests and spends real API money. Before it starts, she states the expected cost (an estimate from token counts and current pricing is acceptable at first), gets approval from whoever owns the budget, and picks the cheapest run that can answer the question.